# Code Review: One Hard-Coded Claude Model for Every Task

**Submitted Python code.** The endpoint classifies files, drafts client updates and writes RFP responses, all through this Claude API call:

```python
response = client.messages.create(
    model="claude-opus-5",
    max_tokens=300,
    messages=[{"role": "user", "content": prompt}],
)
```

**Comment 1: the model is fixed.** The `model` parameter is how a request chooses among Anthropic's four tiers: Claude Fable, Claude Opus, Claude Sonnet and Claude Haiku. This code sends all three tasks to Claude Opus 5. A production app should route different tasks to different models inside the same endpoint. A reasonable split is Haiku for file classification, Sonnet for client updates, and Opus for RFP responses alone.

**Comment 2: no evaluation backs the choice.** An evaluation is a set of example inputs run through each model and scored against what good output means for the use case. It belongs before the production code. Please gather 20 or 30 representative examples from our real workload, which is enough to begin.

**Comment 3: suggested comparison.** Run each example through a loop like this one, where `prompt` is the example's text:

```python
for model in ["claude-haiku-4-5", "claude-sonnet-5", "claude-opus-5"]:
    response = client.messages.create(
        model=model,
        max_tokens=300,
        messages=[{"role": "user", "content": prompt}],
    )
    print(model, response.usage)
```

Keep the prompt and `max_tokens` identical across the three calls so that `model` is the single variable.

**Status:** changes requested until each task has a model chosen from evaluation results.